Marathon training plans are the core feature of a running app. On Claude Haiku 4.5, its developer reserved a fixed number of tokens for the model to reason about mileage and rest days. The model name was changed to Claude Haiku 5.5, and now plan requests fail with an error.

That fixed allowance is manual extended thinking, set through `budget_tokens`. Claude Haiku 5.5 returns an error for it, which is a breaking change from Claude Haiku 4.5.

The fix is to replace `budget_tokens` with adaptive thinking. In that mode Claude Haiku 5.5 determines for itself when to think and how much, and it is on by default. If the developer used the old number to hold down latency or spending, the `effort` parameter is the control to set, since it trades response quality against speed and cost.